An agent and an environment, each created on its own in Claude Managed Agents (beta), need a third resource to bring them together. That resource references one agent and one environment, represents the agent as an instance within that environment, and keeps the conversation history as interactions accumulate. Claude Managed Agents calls it a session. A developer therefore works with three things: the agent, the environment, and the session that points to both.